**How older Claude Code versions handled a stalled AWS chain**

A request that waited forever on AWS credentials was how Claude Code behaved before v2.1.207: a stalled credential chain left it pending rather than failing. Later versions stop the resolve at a time limit, 60 seconds by default, and report an error. The wording also dates the release. Current versions prefix the detail with `Could not load AWS credentials ·`, whereas versions earlier than v2.1.267 printed the shorter line `API Error: AWS default-chain credential resolve timed out`.